# Worked example: wiring a local MCP server into Claude Code 2.1.139

A developer on Claude Code 2.1.139, released May 11, 2026, wrote an MCP stdio server that indexes the files of the current project. Four changes in that release shaped the afternoon.

The server first had to find the project. Version 2.1.139 began passing `CLAUDE_PROJECT_DIR` in the environment of MCP stdio servers, matching hooks, so the server read that variable. Had it been packaged in a plugin, the plugin config could have referenced `${CLAUDE_PROJECT_DIR}` in its commands.

Next came an edit to `.mcp.json`. No restart was needed, because Reconnect in `/mcp` now picked up edits to that file. When a reconnect to a remote server failed later on, the message showed the HTTP status and the URL.

The developer then added a hook that ran a script from a folder with a space in its name. The new exec form, the field `args: string[]`, spawned the command directly without a shell, so the path placeholder needed no quoting.

Finally, the developer noticed that claude.ai MCP connectors were unavailable despite a Claude.ai login. The cause was `ANTHROPIC_API_KEY`. Version 2.1.139 disabled those connectors, along with Remote Control, `/schedule`, and notification preferences, when `ANTHROPIC_API_KEY`, `apiKeyHelper`, or `ANTHROPIC_AUTH_TOKEN` was set. Unsetting the API key brought the features back.